**I'm new to using AI for lesson prep and never know what to look for in a draft. Is there a checklist I can follow before using it with students?**

Claude Academy's "AI Fluency for K-12 Educators" course offers Ms. Okafor's Discernment checklist. Ms. Okafor is the 7th grade science teacher featured in the course's video on AI outputs, and Discernment is the skill of judging what AI returns. Ask four questions of the material:

- Is the content accurate for your subject area?
- Is it at the right level for your learners, with key vocabulary or concepts introduced and supported?
- Does it support what students will do with it and where the lesson needs to go?
- Would anything land badly with your specific students?

In the course exercise, you run this review and then write a concrete revision prompt.